# Comparison: How Zoom Commerce and Zoom Events Scopes Are Shaped

The file `partner-built/zoom-plugin/skills/oauth/references/granular-scopes.md`, part of the Zoom plugin for Claude in anthropics/knowledge-work-plugins, lists the granular OAuth scopes that go with each Zoom API endpoint. Zoom Commerce and Zoom Events differ in it in two ways.

**Number of forms.** The Commerce groups Platform, Product Catalog, Quote and Subscription have `:admin` scopes only, written as `zoom_commerce:<read|write>:<resource>:admin`. The Events groups Attendee Actions, Co Editors, Emails, Event Access, Events and Exhibitors show two strings per endpoint: a base scope, and the same scope with `:admin` appended. Getting an event, for instance, lists both `zoom_events:read:event` and `zoom_events:read:event:admin`.

**Number of action words.** Comparing quotes with events shows that Commerce quotes use two scopes where events use five.

| Operation | Commerce quote | Zoom Events event (base form) |
|---|---|---|
| Get all or list | `zoom_commerce:read:quote:admin` | `zoom_events:read:list_events` |
| Get one | `zoom_commerce:read:quote:admin` | `zoom_events:read:event` |
| Create | `zoom_commerce:write:quote:admin` | `zoom_events:write:event` |
| Update | `zoom_commerce:write:quote:admin` | `zoom_events:update:event` |

One read scope covers both getting all quotes for a Zoom partner and getting quote details by quote reference ID. Events split these into a list scope and a single-event scope. An update to a subscription quote counts as `write`, while an update to an event has its own `update` action. Deleting an event uses `zoom_events:delete:event`.

Each product's write scope also reaches beyond creation. The quote write scope covers submitting a subscription quote for provisioning and previewing delta quote metrics and subscriptions. The event write scope, `zoom_events:write:event`, covers the endpoint named Event actions.